Files API limits on Claude Platform come as two numbers. One applies to each individual upload: a file can be at most 500 MB. The other applies to everything stored: total storage is 1 TB, counted per organization. The Files API is the feature that stores uploads so that Messages API requests can refer to them by `file_id`, and both limits govern what it can hold.